**Late results delivered after Claude's turn ends**

Late results are async tool results that arrive later in the conversation than their calls. Once Claude has ended its turn, an application on the Claude API can deliver them in a `user` message that contains nothing else. Despite the role, the user didn't write that message. If Claude's next response includes a risky call, such as a deploy or refund, the application shouldn't count the results-only message as approval of that call.